Léa's startup sells a recipe-planning app with one C# backend hosted in the United States and a second one just launched in Europe. Both call Claude through Vertex AI, and she wants each backend to use a Vertex location on its own continent. The project still references a very early SDK release, 0.1.0.

The Anthropic C# SDK's Anthropic.Vertex package gained these locations in two steps. Version 0.2.0, released on 2026-04-03, added support for the Vertex US multi-region endpoint. Version 0.3.0, released on 2026-04-10, added the Vertex EU region. For the American backend alone, 0.2.0 would have been enough, but the European one needs at least 0.3.0. Since both share a codebase, Léa should update Anthropic.Vertex to 0.3.0 or a later release.